**Q: Some Claude Code dialogs have tabs along the top. Which keys switch between them, and why do they work from inside the content in some dialogs?**

Tab or Right moves to the next tab through the `tabs:next` action, and Shift+Tab or Left moves to the previous one through `tabs:previous`. Both actions are in the `Tabs` keybinding context, which covers tab navigation components.

The general rule in a tabbed dialog is that these keys switch tabs while the tab row has focus. Some dialogs go further: in `/help` and `/sandbox`, for example, the tab-switching keys also work from inside the tab's content. If the keys do nothing in another dialog, use `Up` and `Down` to move focus to the tab row first.